Every Sunday evening, a statistics instructor sits down to improve his lecture handouts and ends up fixing mismatched braces and misaligned boxes instead. By the time the formulas look right, he has no energy left to ask whether the examples come in a sensible order.

Claude takes over the part that is eating his evenings. It can process visual content, such as a photo of a handwritten page, and translate the mathematical notation into proper syntax for LaTeX, the typesetting system his handouts use. He photographs his notes, uploads the images to a Claude chat, and describes the handout he wants from them. With Claude writing the typesetting commands and formatting the boxes, his own time goes to refining pedagogy: the explanations, the sequence and the choice of examples.